**Q: Can Claude Desktop's web fetch go through our own MCP server?**

Yes. Set `replacesBuiltinTools` on a local or remote entry in `managedMcpServers`, the managed configuration key that holds your MCP server entries. Web fetch then gets every page through a tool of that server, and the server decides what it reaches.

Set it on one server only. If more than one entry has it, web fetch turns off.

Check device versions as well. The setting entered the configuration reference in Claude Desktop v18.19841.1 (2026-12-01), but it works in versions from 6.28899.6. In 6.28899.2 it only turns web fetch off, so devices on that version lose web fetch and nothing is routed through your server.